**The route name appears twice in a Compose-based tunnel**

When a Claude Enterprise MCP tunnel runs on Docker Compose, a new server's route name gets written in two places. One is the line that ties the name to an internal address, and the other is a list entry holding only the name.

```yaml
# config/mcp-proxy.yaml
routes:
  docs: http://docs-mcp.example.corp:8080
```

```yaml
# config/tunnel-client.yaml
servers:
  - name: docs
```

Of the two files, the one that also receives changes to proxy settings is `config/mcp-proxy.yaml`.